Editors at a regional newspaper like the headlines that Claude 4.6 suggests and want no model change while the tool is ported to Rust on AWS. One engineer proposes locking the dependency to an earlier release that suits the older model.

For Claude 4.6 and earlier on Amazon Bedrock, there is no older Rust release to pin. The official Claude API Rust SDK, in beta, starts at `anthropic` 0.1.0, and versions 0.0.x are a community crate with a different interface. The fix is an `anthropic-version` header added to the call, and its value depends on the client module in use. The usual form is:

```rust
.header("anthropic-version", "bedrock-2023-05-31")
```

A client from the `bedrock_mantle` module in `anthropic::platforms` takes a different value:

```rust
.header("anthropic-version", "2023-06-01")
```